A new hire at a bike-share operator inherits a maintenance agent that chats with mechanics while slow fleet scans run. In the request code she finds the string `managed-agents-2026-04-01`, cannot tell what it does, and considers deleting it as clutter.

The string should stay, because it is a beta header. On Claude Platform, a beta header gives access to experimental features and new model capabilities before they become part of the standard API. This particular one is required for async tools in Claude Managed Agents, the beta feature that lets her agent answer messages while tool calls are still running.

The header and the session setting are two separate things. The header opens access to the beta, and setting `async_tools` to `{"type": "enabled"}` at session creation turns async tools on for that session. Her agent needs both, along with a supported model such as Claude Opus 5.5.